A team moving its Claude workload from one cloud to another keeps stable access to reasoning before answers on seven platform options. They are Amazon Bedrock, Amazon Bedrock (bedrock-runtime), Claude Platform on AWS, Microsoft Foundry, the Google managed and Anthropic managed forms of Claude Models on Google Cloud, and the Claude API itself. As for zero data retention (ZDR), Covered Models are subject to restrictions, though the thinking feature is ZDR eligible.